An operations analyst wants colleagues to record a purchase from inside the email agent demo (`anthropics/claude-agent-sdk-demos`). So far he has a bare function that takes an amount, with nothing declaring its name or which inputs it expects.

In the email agent's UI State and Components Specification, this is an action file such as `agent/custom_scripts/actions/add-expense.ts`. It exports a `config` of type `ActionTemplate` and an async `handler`. The config has `id`, `name`, `description`, `icon` and a `parameterSchema` object listing `properties` and `required`. A shortened TypeScript version:

```typescript
export const config: ActionTemplate = {
  id: "add_expense",
  name: "Add Expense",
  description: "Add an expense to the financial dashboard",
  icon: "💰",
  parameterSchema: {
    type: "object",
    properties: {
      amount: { type: "number", description: "Amount in dollars" }
    },
    required: ["amount"]
  }
};

export async function handler(
  params: { amount: number },
  context: ActionContext
): Promise<ActionResult> {
  // ...
}
```

His existing logic moves into `handler`, which resolves to an `ActionResult`.